On machines it owns, a 3D-printing service runs one program that picks up agent jobs and another that only draws the queue on a monitor. The developer wants each program to hold just the permissions it uses.

Claude Platform on AWS divides environment work routes for Claude Managed Agents between two IAM actions:

```text
GetEnvironment
  GET  /v1/environments/{id}/work
  GET  /v1/environments/{id}/work/{work_id}
  GET  /v1/environments/{id}/work/stats

ProcessEnvironmentWork
  GET  /v1/environments/{id}/work/poll
  POST /v1/environments/{id}/work/{work_id}
  POST /v1/environments/{id}/work/{work_id}/ack
  POST /v1/environments/{id}/work/{work_id}/heartbeat
  POST /v1/environments/{id}/work/{work_id}/stop
```

The monitor program reads the work list, single items and stats, so `GetEnvironment` is sufficient. The job program needs `ProcessEnvironmentWork`. Polling is the exception to watch: `/work/poll` is a `GET`, yet `GetEnvironment` does not authorize it. If the job program also reads a work item or the stats, it needs both actions.